**Keeping records, and knowing the limits of the guidance**

Ingrid, an operations lead, is designing a child safety program for a chat product built on Anthropic's API. She would like to publish a summary of the team's work someday, but moderators currently handle incidents without recording them. She also hopes that following Anthropic's advice will settle her legal questions.

On the first point, Anthropic's child safety guidance for developers suggests considering logging for the purposes of transparency reporting as the program is built. Ingrid can plan for logging now, while the design is still open.

On the second, the guidance will not settle anything legally. It is provided for informational purposes only and does not constitute legal advice or endorsement by Anthropic, although it names outside organizations such as Thorn and the Tech Coalition. For her company's specific obligations, Ingrid should consult its own legal counsel.